Anthropic's August 2026 cost guide for Claude describes two ways that a mismatch between model and task wastes money. Giving complex reasoning to a less expensive model often makes the finished task more expensive, since the model burns tokens on retries and its output needs more human correction. In the other direction, a frontier model assigned to basic document processing means paying for capabilities that the task never uses.